A sewing app's assistant answers two sorts of messages in one chat: quick ones such as how much seam allowance to leave, and hard ones such as redrafting a pattern for new measurements. The developer wants extra work spent only on the second sort.

Per-message effort on the Claude API does this: it raises effort, the number of tokens the model spends, for just the user turns that need it, and it keeps the cached prefix. The application still needs some way to decide which turns are hard.

Where it already knows the task type, say because the user tapped "Alter pattern", that is enough. For free-typed messages, a classifier has to judge. The classifier adds its own wait before the reply, and it will sometimes label a turn wrongly, so the developer counts both its delay and its mistakes when evaluating the design.